**`image_dimensions_too_large` (Claude Messages API)**

`image_dimensions_too_large` is an error code that the Claude Messages API returns with HTTP status 400. It reports that the longest side of one or more images in the request exceeds the image size limit. The images at fault are the ones listed in `paths`. Each of them can be scaled so that neither side exceeds `max_side_length_pixels`, or it can be removed from the request. After that change, the caller retries. The error's `details` have the type `ImageDimensionsTooLargeErrorDetails`.

```
error_code: "image_dimensions_too_large"
```